Four shell variables fill in the curl command below: `AWS_REGION` for the host name, `SKILL_ID` for the path, and `ANTHROPIC_AWS_API_KEY` and `ANTHROPIC_AWS_WORKSPACE_ID` for the headers. The skill file is attached with `-F`.

```bash
curl https://aws-external-anthropic.$AWS_REGION.api.aws/v1/skills/$SKILL_ID/versions \
    -H 'Content-Type: multipart/form-data' \
    -H 'anthropic-version: 2026-10-21' \
    -H "Authorization: Bearer $ANTHROPIC_AWS_API_KEY" \
    -H "anthropic-workspace-id: $ANTHROPIC_AWS_WORKSPACE_ID" \
    -F 'files[]=@/path/to/file'
```

Running it uploads a new version of the skill, using the beta Create Skill Version method as offered on Claude Platform on AWS.